**Post-incident review: a Claude Code spending alert that fired late**

*What happened.* A team in San Francisco polled the Claude Code Analytics API every five minutes and paged an engineer when the day's `estimated_cost.amount` total, which is in cents USD, crossed a threshold. One afternoon a burst of Claude Code sessions went unreported for about an hour. Later that day the total stopped moving while developers were still working.

*Cause 1: the API is not a live feed.* It offers daily aggregated metrics and cannot return real-time ones. Data typically arrives within 1 hour of the activity finishing, and a response includes only data older than 1 hour, a rule that keeps pagination results consistent. A shorter polling interval could not have surfaced the burst sooner.

*Cause 2: the job used the local date.* Every date in the API is UTC. The `starting_at` parameter is a YYYY-MM-DD value meaning UTC midnight of that day, and it returns that single day. UTC midnight falls in the late afternoon in San Francisco, so evening work belonged to the next date. The Python fix was small:

```python
from datetime import datetime, timezone

starting_at = datetime.now(timezone.utc).strftime("%Y-%m-%d")
```

*What it cost.* The polling added no charge, as Claude Code Analytics API calls are free. The harm was the late page.

*Actions.*
- Move alerting to the OpenTelemetry integration, the option to consider for real-time monitoring of Claude Code.
- Keep the Claude Code Analytics API for the morning cost report, requesting the previous UTC day more than an hour after it ends.
- Label report columns as UTC days.